**Q: I'm new to this and don't have a dataset ready yet. Can I still get a feel for how Claude Science works?**

Yes, through the example sessions. Go to claude.ai/science and open one. When you reach the end of the example, send a message there, and the session continues in your own chat. No data of your own is needed to start this way.

Claude Science is a set of plugins and interactive viewers for analyzing data, searching the literature, and exploring results in a Claude chat. Running an analysis requires the **Claude Science: Research and analysis** set of plugins, so add that one during setup.